A product manager for a travel-booking agent has results for many model settings and wants charts showing how quality trades off against verbosity, money and waiting time. The eval-audit-and-sweep skill, from Anthropic's "Picking the Right Model" workshop, covers this in its sweep phase, where an eval is run across models and inference parameters. It tells Claude to produce three PNG plots. Every plot has pass rate (%) on the y-axis and a per-task average on the x-axis:

1. average output tokens per task,
2. average agent cost per task,
3. average time to last token per task.

All three use the same layout so they read as a set. The skill adds a caveat about the third: if configurations ran under different concurrency loads, retry backoff inflates their duration, so the time-to-last-token plot is only indicative unless every configuration ran under the same load.